Merge approval for Claude organizations has two steps, one on each side, and the merge into a parent organization (the entity holding shared single sign-on settings) completes only when both are done. An Owner or Primary Owner of the invited organization accepts at claude.ai/settings/join-proposal. An Owner or Admin of an organization already under the parent approves from Organization settings > Organization and access > Pending Organizations, or from the link in the "Parent Organization Update: New Member Organization Proposed" email. Only one approval is required if the initiator is also an Admin/Owner in the invited organization.